Claude Tag transcripts carry no default retention period in the Compliance API for Claude Enterprise, yet four Slack-related events delete them. These are removing the channel from Claude Tag (apart from what a channel removal leaves), deleting the channel in Slack, disconnecting the Slack workspace or Enterprise Grid, and uninstalling the Slack app from a workspace. Any transcript the organization must keep should be exported before a channel is removed or a workspace is disconnected.